Salesforce in Claude is a plugin for sellers that Anthropic announced under the title "Bringing Salesforce into Claude." It supports four sales tasks: researching companies, prepping for calls, reviewing pipeline and drafting CRM updates, where CRM means customer relationship management. Anthropic described the plugin as new when it announced it.